**Field types and positions read from a picture of the page**

Where a form field sits and what type it is can be seen once a PDF page becomes an image. An Agent Skill can take advantage of that by telling Claude to run `python scripts/pdf_to_images.py form.pdf`, a script the author must create, and then examine every resulting page image for form fields. The approach applies when an input can be rendered as an image. It is called visual analysis and relies on Claude's vision capabilities for layouts and structures.